**Connector usage in the Claude API**

Organizations on a Claude Enterprise plan can measure how their connectors are used through the Get Connector Usage endpoint of the Claude API, `GET /v1/organizations/analytics/connectors`. The call needs an API key that carries the `read:analytics` scope. It reports usage metrics per connector for the organization on a given day, and the rows are sorted by connector name.

The day is chosen with the optional `date` query parameter, a UTC date written as YYYY-MM-DD. The earliest accepted value is 2026-01-01. A second parameter, `starting_date`, asks for a range of days instead, and a request uses one of the two, not both.

```
GET /v1/organizations/analytics/connectors?date=2026-03-10
```

Recent days need some care. Data typically becomes available after a 1-day lag, though the lag varies by query, and the figures may be revised by a few percent over the following days. When the requested date is too recent, the error names the latest day that is available.

A connector's name can come from various sources, so the endpoint normalizes names. "Atlassian MCP server" and "mcp-atlassian" are both reported as "atlassian".

Results are paginated with a cursor. The `limit` parameter sets the number of results per page, from 1 to 1000, with 100 as the default. To continue, the client copies the `next_page` value from one response into the `page` parameter of the next request. That cursor is opaque, so the client passes it along unchanged.